The predicate check is the first step of counter mode (`/ip-legal:takedown --counter`) in the takedown skill of Anthropic's claude-for-legal ip-legal plugin. Before drafting a DMCA counter-notice, Claude is told to confirm four things. The content came down in response to a §512 notice, not a terms-of-service action by the host. The user believes in good faith that it was removed by mistake or misidentification. The user is prepared to consent to federal court jurisdiction in the original sender's district, or to designate one if outside the US. Finally, the decision was deliberate, neither reactive nor made without attorney input.